**Why would anyone run the exact same Claude API config twice? Looks like a typo in the plan I inherited.**

It's deliberate. A measured latency search, which compares many speed changes on an eval, opens with a baseline run that contains no candidate at all. The current setup is run two times, side by side, over the same tasks. Since nothing differs between the two, whatever gap appears is the noise, and you record it on two axes: in seconds and in quality. This run comes before the decision rules get their numbers, because those rules (the quality test, the cost limit, the test for a difference in seconds) are written with their figures filled in.